**We bucket Security posture controls from the Compliance API by `rating` alone. What are we glossing over?**

In the response of `GET /v1/compliance/organizations/{organization_id}/security_posture`, several `status` values map to one `rating`, so read `status` as well. Three of the cases to check are these:

- The `passed` rating takes in every control with an accepted risk in effect. Look for the statuses `failed_check_accepted_risk` and `attested_accepted_risk` to separate them.
- The `not_attested` rating takes in entries with the status `attestation_not_enabled`, where nobody can attest to the control. The Security posture page labels those entries Descriptive.
- The `descriptive` rating can conceal a control that could not be read. Its status is `not_evaluated`.

A bucket that looks clean by `rating` may therefore hold failing checks whose risk someone accepted, or settings that were never read for that response.